Understanding what is in a podcast or video recording is the starting point for editing it or writing about it. A user whose recordings are on Riverside, the end-to-end video and podcast platform, can give Claude that understanding by adding the Riverside connector from the Claude marketplace. In the listing's words, "Once connected, Claude can read your transcripts and understand what's in your recordings." The condition matters: the access begins only once the connector is in place.